A two-person team building a veterinary scheduling tool wants the smallest working settings file for the proxy in front of its internal MCP server, plus more detailed logs while testing.

The proxy for MCP tunnels on Claude Platform (research preview) always requires four fields: `listen_addr` for the address and port to listen on, `tls.cert_file` and `tls.key_file` for the paths to the server TLS certificate and private key, and `routes`, which maps hostnames to upstream URLs.

Logging and shutdown settings are optional. `log_level` accepts `debug`, `info`, `warn` or `error` and defaults to `info`. `shutdown_timeout` sets how long the proxy waits for in-flight requests during graceful shutdown and defaults to `30s`. For verbose logs, the team adds one line beside the required fields:

```yaml
log_level: debug
```

Leaving `shutdown_timeout` out keeps the 30-second wait.